**Design note: directory layout for browser uploads and downloads**

*Scope.* This note fixes how an agent on the beta browser toolset (Anthropic's Python and TypeScript SDKs) handles files. The file policy is `BetaLocalFilePolicy` in Python and `BetaNodeFilePolicy` in TypeScript. It names the upload roots, the directories uploads may come from, and one download directory.

*Decision 1: sibling directories, with no links between them.* Uploads come from `/task/uploads` and downloads land in `/task/downloads`. The policy raises a configuration error if the download directory is an upload root, lies within one, or encloses one. Symlinks can slip past that check, so deployment must ensure that no link makes the directories identical or nested.

*Decision 2: the browser shares the SDK's filesystem.* For every upload, the SDK resolves the path through any symlinks and refuses it if it ends up outside the roots. The shipped policy does this on the filesystem of the SDK's own process. A remote browser would not be protected by it, so this layout applies only to a browser that shares that filesystem.

*Decision 3: download paths stay hidden.* We set `expose_download_paths` (`exposeDownloadPaths` in TypeScript) to false. A download's `path` enters the state report only under two conditions together: the option is true, and the file is inside the download directory.

*Decision 4: failure messages are constants.* When the driver reports a `download_failed` state change, it writes `error` as a fixed phrase such as "download failed". Exception text is never copied in, because it can contain the path or the URL. Copying it could reveal the path that decision 3 withholds.